An administrator may find that the Claude Desktop on 3P window reaches the network through the corporate proxy while sessions bypass it. One cause lies in what the OS or PAC (proxy auto-configuration) script returned for the inference endpoint, meaning the gateway URL or provider endpoint. If it said `DIRECT`, or named nothing but SOCKS, the component that runs sessions can be left without a proxy. That component is called the agent, the Claude Code engine behind each session.